**Q: Managed Agents has vaults for secrets. When would I skip them and run the authenticated call on my own machine?**

A vault `environment_variable` credential shows the agent's shell a placeholder and substitutes the real secret at egress. It is the first thing to consider in Claude Managed Agents cloud environments. Four situations call for keeping the secret host-side through a custom tool that your own process executes:

- You use self-hosted sandboxes, where env-var credentials are not yet supported.
- The client program validates the credential's format locally and rejects the placeholder.
- The secret must never leave your infrastructure.
- The call needs binaries that live on your host.

In those cases, declare a custom tool, run the call yourself when an allowed `agent.custom_tool_use` event arrives, and reply with `user.custom_tool_result`.